A developer adapting Anthropic's Claude for Financial Advisors plugin for his firm wonders when the main conversation may query a data platform directly instead of through a helper. In the alts-brief skill, platform reads go out as `claude-for-financial-advisors:source-extract` subagent dispatches, each returning a filled schema block. Before the brief is written, Claude calls a platform's tools itself in only four cases: the dispatch errors, it is refused because the concurrent-subagent limit is reached, it returns `CANNOT CALL`, or it hasn't come back by the time Claude would otherwise end its turn. Claude then does that read inline with the same platform, tools and schema, and the result enters the brief exactly as a returned block would. Every case is something a dispatch did, so the skill forbids reading a platform inline in place of its dispatch, ahead of it, or to check a client's name.